A logistics startup uses Claude Opus 5.6 (`claude-opus-5-6`) for two jobs: tagging delivery notes and replanning routes after a warehouse closes. The team wants light reasoning for the first job and deep reasoning for the second, and one engineer is looking for a token count to set.

Claude Opus 5.6 uses adaptive thinking, the mode in which Claude determines when and how much to think. In this mode, a Messages API request steers depth with the `effort` parameter, not with a token budget. The parameter sits inside `output_config`:

```json
{
  "thinking": {"type": "adaptive"},
  "output_config": {"effort": "medium"}
}
```

The levels, from least thinking to most, are `low`, `medium`, `high`, `xhigh`, and `max`. The team can send `low` for tagging and `high` for route planning. Support for the top two levels, `xhigh` and `max`, depends on the model, so the team confirms it before using either.